A live sales-chat widget for a furniture store summarizes long conversations, and testers have two complaints. Shoppers wait while the summary is written, and the exact wording of their last few messages disappears into it.

The widget runs the basic loop of on-demand compaction, a Claude API beta (header `compact-2026-09-04`) where a request with the `compaction` parameter returns a summary block that replaces earlier messages. Two variants address the complaints. Compaction that keeps recent turns preserves the last turns word for word. Compaction in the background lets the conversation carry on while the summary is being written. The developer doesn't have to choose, because the two can be combined.

One more topic matters if the widget sends Claude's thinking blocks back in its history. With either variant, the guidance on compaction and preserved thinking then applies.